A logistics firm is about to launch a shipment-tracking agent on Claude Managed Agents (beta), Anthropic's hosted surface for stateful agents. The engineer in charge has a spreadsheet open and is checking the agent's configuration against security recommendations one row at a time.

The `claude-api` skill bundled with Claude Code does that comparison. Its `managed-agents-secure` subcommand holds an agent's settings up against the guide "Secure your Managed Agents deployment":

```text
/claude-api managed-agents-secure
```

The skill needs to know which agent to examine. The engineer can type the agent's ID right after the subcommand, and if he leaves it off, the skill asks for it. Two prerequisites apply: the `ant` CLI must be set up for the agent's workspace, and Claude Code must be a current version. The check is read-only and returns recommended values for the settings to change.